`/written-consent`, the board-consent drafting skill in the corporate-legal plugin of Anthropic's claude-for-legal repository, provides a five-part brief when a non-lawyer user has not yet reviewed the consent with an attorney. The brief covers what the action is (the resolution); what the analysis found (state-law notice, signature threshold, any flagged conflicts); open questions, meaning anything flagged for attorney verification; what could go wrong; and what to ask the attorney. The user is meant to bring the brief to an attorney.